**`data-source-aggregate-document` in ASM**

`data-source-aggregate-document` links a calculated value in Allotrope Simple Model (ASM) output to the data it was computed from. The field classification guide of the instrument-data-to-allotrope skill (Bio-Research plugin) says to always include this link when creating calculated values. It holds a `data-source-document` array whose entries carry `data-source-identifier` and `data-source-feature`, and it sits beside `calculated-data-name`, `calculated-result` (value and unit) and `calculated-data-identifier`.

```json
{
    "calculated-data-name": "DIN",
    "calculated-result": {"value": 5.8, "unit": "(unitless)"},
    "calculated-data-identifier": "TEST_ID_147",
    "data-source-aggregate-document": {
        "data-source-document": [{
            "data-source-identifier": "TEST_ID_145",
            "data-source-feature": "sample"
        }]
    }
}
```